Claude Code will not overwrite a federation profile when you sign in to the Claude Console without an API key; it refuses the sign-in if the target turns out to be one. The target of this keyless sign-in (v2.1.242 or later) is one of three Anthropic profiles: the one that `ANTHROPIC_PROFILE` names, the profile currently active, or the profile called `default`.